**Request format of the Anthropic managed offering**

Requests to Claude Models on Google Cloud (Anthropic managed), the Google Cloud offering in which Anthropic operates the Claude API, look like ordinary Claude API requests. The API surface consists of Claude API endpoints, written `/v1/{endpoint}`. You name the model with `model` in the request body, and you send the version in the `anthropic-version` header. The Google managed offering places both values differently.